Ten million base input tokens and two million output tokens cost $200 USD on Claude Fable 5.1 or Claude Mythos 5.1, which charge $10 per million input tokens and $50 per million output tokens. The same token counts cost $160 USD at $8 per million for input and $40 per million for output. Those lower rates belong to Claude Fable 5.2 and, identically, to Claude Mythos 5.2.